Claude Platform's Rate Limits API, which requires Admin API credentials, reads limits for both an organization and its workspaces but writes them only for workspaces. Its write operation, the Set Workspace Rate Limits endpoint, sets or clears a workspace's overrides (values that the workspace stores in place of the organization's) for a single rate limit group in each request. No endpoint in this API changes the organization's own limits, and higher ones must be requested through a separate process. Setting workspace rate limits is not available on Claude Platform on AWS.